A studio's fantasy game generates tavern gossip with Claude, and its request builder has always attached a few sampling knobs meant to tune randomness. After the team changes its `anthropic-version` header to `2026-10-21`, every dialogue request fails with a 400 error. Switching to another Claude model changes nothing.

The cause is the API version. In Claude API version `2026-10-21`, the Messages API no longer has the request parameters `temperature`, `top_p`, and `top_k`. Sending any one of the three returns a 400 error on every model, which explains why swapping models did not help.

The fix is to delete those keys from the request body entirely. Dropping only `temperature` is insufficient if `top_p` or `top_k` is still present, since each triggers the error by itself. The team should also check shared wrappers and default settings that might add these parameters to outgoing requests.